**`anthropic.MessageCreateParamsContainerUnion`: the variant for a bare id**

`MessageCreateParamsContainerUnion` is the Go type of the `Container` request field. After programmatic tool calling returns a pending call as a `ToolUseBlock`, the union's `OfString` variant carries the container id back to the Claude API, wrapped in `anthropic.String`. Leaving the id out gets the follow-up request rejected. That request's user message is limited to `tool_result` blocks.

```go
Container: anthropic.MessageCreateParamsContainerUnion{OfString: anthropic.String(id)},
```